An event planner suspects that her team logged plenty of expenses without attaching receipts, and she would like to know how many before her accountant asks. If Expensify is connected, the `tax-prep` skill in Anthropic's small-business plugin covers this. Expensify is read-only in the skill, and it adds one thing: the expenses with no receipt attached.

Claude is told to surface the total and the count of those expenses alongside the tax estimate. The skill's reasoning is that "an unsubstantiated deduction is the item the accountant will ask about first, and it is cheaper to find now than in April." The planner sees both figures next to her estimate. Since access is read-only, the skill changes nothing in Expensify.